An online furniture shop asks its agent to review every open support ticket and list the most common complaints. The ticket tool returns about 3 MiB of text with no error, yet the summary misses complaints that the developer knows are in the data.

The shop uses self-hosted Claude Managed Agents, with tickets coming from a Model Context Protocol (MCP) server, a server that gives agents tools for systems such as an issue tracker. Long MCP tool results are shortened. The self-hosted server stores up to 8 MiB of a result, but the model might read only part of it. A 3 MiB result is small enough to be accepted and stored, which doesn't guarantee that the model read all of it.

The developer can change the ticket tool to return smaller batches, such as one product category per call, and have the agent work through them in turn.